A travel company's developer runs a booking chatbot through Claude Platform API access, plus a second deployment on Amazon Bedrock. He hears that colleagues' claude.ai prompts pass through a company checkpoint before reaching the model, and he wants the same switch for both chatbots.

That checkpoint is Inference hooks, which send governed prompts to an organization's AI security server for an allow or deny verdict. Neither of his deployments qualifies. Claude Platform organizations, meaning API access through the Platform, are out of scope. The feature is also unavailable on Amazon Bedrock and on Google Cloud.

Inference hooks belong to Claude Enterprise organizations. Within the company's Enterprise organization, configuring them takes the `organization:manage` permission in claude.ai, which only the Owner and Primary owner roles hold. To change the setup for staff conversations, he needs someone in one of those two roles.